After a webhook wakes it, a sports-league scheduler's worker should handle whatever jobs are waiting and then finish. The developer's home-made version counts empty polls and quits after a few, and he is unsure who should mark each job as stopped.

In a Claude Managed Agents self-hosted sandbox, where his process executes the agent's tools, the work poller covers this with three options. `drain=True` ends the iteration once the queue is empty. `block_ms=None` makes polling non-blocking. `auto_stop=False` turns off the poller's own stop signal, because `handle_item`, the worker method that services each claimed item, force-stops the work item itself. With the Python SDK:

```python
client.beta.environments.work.poller(
    environment_id=environment_id,
    environment_key=environment_key,
    block_ms=None,
    reclaim_older_than_ms=2000,
    drain=True,
    auto_stop=False,
)
```

Iterate over it with `async for` in a background task, not inside the HTTP handler, and pass each item to `handle_item()`.